**The helper just rebuilt my thread, and the very next continue call came back `thread_not_found` again. What does that tell me?**

It suggests that the Claude API might be unable to store this particular conversation. With message threads (beta), a replay is a new create request carrying the full conversation, and normally the next turn continues from its response `id`. A second `thread_not_found` on that first continue request means the replay didn't give you a usable thread.

What the SDK helper does next depends on how you created it. With `unsupported_request_behavior` set to `continue_unthreaded` (Python spelling), it stops using the `thread` parameter. Without that setting, it replays the whole conversation on every turn. A tool runner that creates its own thread has the setting on by default.